The company brand is listed in Noor's Settings under its proper title, so the rollout looked finished. When she asks for a conference deck, though, Claude can't read the brand's files. The developer who packaged them had put everything in a folder called `brand-kit`.

In Claude Desktop on third-party (3P), a design system holds the brand and style templates that Claude follows for designs and slides, and organizations share one as a plugin. If a design system appears but Claude can't read it, the thing to check is the name of its folder inside the plugin, which must be exactly `design-system`:

```text
acme-design-system/
  .claude-plugin/
    plugin.json
  design-system/
    README.md
    tokens.json
    tokens.css
```

The developer renames `brand-kit` to `design-system` and raises `version` in plugin.json, a field to increase whenever the files change.